**README.md and Claude skill folders**

README.md should not be placed inside a Claude skill folder, according to Anthropic's "The Complete Guide to Building Skills for Claude." All of a skill's documentation goes either in SKILL.md, the main skill file, or in the references/ directory. The guide adds one note about distribution: an author sharing a skill via GitHub will still want a repo-level README written for human users.